A pull request for a warehouse slotting tool adds one line to a Python Messages API call so that Claude reasons through shelf assignments before answering:

```python
thinking={"type": "adaptive"},
```

The reviewer leaves a question before approving: where does this feature stand on data handling?

Thinking on Claude Platform has two eligibilities, each with one qualification. It is eligible for zero data retention, with restrictions that apply to Covered Models. It is also eligible for HIPAA readiness, except for thinking titles, the short status lines shown while Claude thinks. A HIPAA-enabled organization that sends the `thinking-display-titles-2026-12-01` beta header receives a 400 error. The endpoint that these statements cover is `/v1/messages` called with `thinking`, which is the call in the pull request. The author can reply with both eligibilities, the Covered Models restriction and the titles exclusion.